Designing a logo from scratch is a task that Anthropic's Nate Parrott steers people away from in the tool he built, because it lacks an image model and was not made to generate images. Importing an existing logo and other assets works better. What the tool offers instead is a set of options and starting points, from which the person picks a single version or merges several. That division of work describes Claude Design.